A vendor has delivered a component late, and the product owner of a mobile banking feature has started a workaround that may or may not recover the lost time. He hesitates to report trouble before he knows the result. In the Green/Yellow/Red status framework of the stakeholder-update skill, part of Anthropic's product-management plugin, this situation fits Yellow, which stands for At Risk. Yellow applies when progress is slower than planned or a risk has materialized, when mitigation is underway but the outcome is uncertain, and when commitments may be missed without intervention or a scope adjustment. The skill says to use Yellow proactively, and gives the reason: the earlier a risk is flagged, the more options remain. The product owner reports Yellow now rather than waiting to see how the workaround ends.